Customers of a supply-chain dependency scanner sign in with the scanner's own accounts. A developer writing a "what you'll need" box above the Anthropic button assumes those credentials will carry over.

The box should ask for an Anthropic account. The button creates a Claude Platform enrollment link, which opens the Verification Portal at `portal.anthropic.com` so the customer can link their user profile to their Anthropic organization. The first step there is logging in with an Anthropic account. Someone who has none for the Claude Console or claude.ai creates one at that step.

Two more lines belong in the box. The portal keeps its own login session, so being signed in to the Claude Console or claude.ai does not skip the login. A person in several Anthropic organizations picks the one to link, and must be an admin or owner of it.